**The Zoom Docs API reference in the Zoom plugin**

Anthropic's knowledge-work-plugins repository on GitHub contains a Zoom plugin under `partner-built/zoom-plugin`, a Claude plugin for planning, building and debugging Zoom integrations. Its rest-api skill carries a set of reference files, and one of them, `zoom-docs.md`, covers the Zoom Docs API. The file is an endpoint inventory: a list of every HTTP method and path that the API offers. It mirrors the official Zoom API Hub OpenAPI document published at https://developers.zoom.us/api-hub/zoom-docs/methods/endpoints.json.

All requests to the Zoom Docs API go to the base URL `https://api.zoom.us/v2`, and every endpoint path starts with `/docs/`.

The inventory counts 16 endpoint operations. An operation is one method on one path, and several operations can share a path, so the 16 operations fit into 11 path templates. They are grouped under 6 tags:

| Tag | Operations |
|---|---|
| Collaborator | 4 |
| Export | 2 |
| File Management | 5 |
| File Uploads | 1 |
| General Access | 2 |
| Import | 2 |

File Management is the largest group and File Uploads the smallest.

The methods and paths in `zoom-docs.md` are generated from the `paths` object of the official Zoom API Hub document, and the file is intended for endpoint discovery and inventory. It draws a line between itself and the skill's `../examples/` directory: that directory is there for orchestration patterns, and it is not the canonical source of path names.